**Priority "now" messages in SDK sessions**

A message sent with priority "now" in a Claude Code SDK session stopped cancelling web work in version 2.1.287, released October 1, 2026. If a web fetch or web search is running when the message arrives, it keeps loading in the background. Before that improvement, the "now" message cancelled the running fetch or search.